Verified work emails, direct dials, firmographics, technographics and org structure are five examples out of 300+ data points that can be added to contacts and companies from Claude. The figure comes from ZoomInfo's listing in the Claude marketplace. The product that does this enrichment, and that also runs lead generation and builds targeted lists of prospects and accounts, is the ZoomInfo connector.